**The `modelPicker` setting**

`modelPicker` is a Claude Code setting, added in version 2.1.243 on August 25, 2026, for curating what the `/model` picker offers. It takes an ordered list of models with labels. Any spelling of a model id was accepted, Vertex and Bedrock ids included. The curated list could either be appended to the built-in lineup or replace that lineup.